**Shared libraries, interface files and regenerated output under GPLv3**

When a program is specifically designed to require a shared library or a dynamically linked subprogram, such as by intimate data communication or control flow, that library's source code counts along with the program's own. Interface definition files associated with the source files count too, while material that users can automatically regenerate from the other parts may be left out. A work in source code form simply serves as its own. These rules set the scope of "Corresponding Source" in the GNU General Public License v3.0, the FFmpeg 7.0.2 license reproduced in the third-party notices of Anthropic's anthropics/skills repository.